Timing for a recurring Claude Managed Agents (beta) run is described with two values: a cron string such as `0 20 * * 5`, and an IANA timezone identifier such as `America/New_York`. Nothing finer than a minute can be specified. The values go in `expression` and `timezone`, next to `"type": "cron"`, inside the deployment's `schedule` object:

```json
"schedule": {
  "type": "cron",
  "expression": "0 20 * * 5",
  "timezone": "America/New_York"
}
```